Over 2 million customer conversations resolved through AI automation, 700% growth in adoption of an AI agent within a single year, and 71% of in-house support automated across live chat and email: Anthropic's customer story attributes these numbers to Tidio's work with Claude. The agent whose adoption rose by 700% is Lyro, which Tidio offers as part of its e-commerce-focused customer service platform.